**Q: How do Bristol Myers Squibb's scientists use Claude for drug discovery specifically?**

Anthropic's case study describes scientists at Bristol Myers Squibb (BMS) using Claude to connect lab notebooks and past studies. Doing so helped them find drug discovery opportunities and pursue investigations faster, across a broader span of data. BMS teams were also already exploring how Claude Science, which Anthropic had newly announced at the time, could help the company move faster across early-stage discovery. The case study presents the Claude Science work as exploration and reports no results from it.